"— not shown on file provided" is the marker Claude writes where a number cannot be read from, or does not appear in, the files a prospective client supplied. Inventing a value is never allowed. The marker is skipped only when a meeting-intelligence tool such as Zocks recorded that fact during an earlier conversation with the prospect; the captured fact then fills the gap, always labelled as from that conversation. These rules govern file cleaning in prospect-intake, a skill in Anthropic's Claude for Financial Advisors plugin.